**Are Safety Case permissions limited to one workspace?**

*I assumed Safety Cases access on Claude Models on Google Cloud (Anthropic managed) works per workspace, and that Viewer could at least list cases. True?*

Neither assumption holds. The compliance permissions authorize the Safety Cases API for every workspace in your organization, and `roles/claude.admin` is the only predefined role that has them, including the read-only ones. There are five:

- `complianceReviewCases.list`: `GET /v1/compliance/review/cases`
- `complianceReviewCases.get`: `GET /v1/compliance/review/cases/{id}`
- `complianceReviewCases.update`: `POST /v1/compliance/review/cases/{id}/respond`
- `complianceReviewNotices.list`: `GET /v1/compliance/review/notices`
- `complianceReviewItems.get`: `GET /v1/compliance/review/items/{id}`

A caller with only `roles/claude.viewer` or `roles/claude.user` gets HTTP 403 on these routes.